Players of a fantasy story game report that a character keeps forgetting its own name. The developer chose the export option that should carry whole conversations, yet the records in her monitoring tool contain neither the text sent to Claude nor the replies.

She is using OpenTelemetry export from the Claude API, where a destination (an OTLP endpoint with credentials) receives spans, the records of model requests and tool uses. Her destination is set to **Full content**, and that setting alone doesn't guarantee that prompts and responses appear in the spans.

When spans lack prompts or responses under **Full content**, the organization might have a HIPAA or FERPA data-handling restriction with Anthropic. Her next step is to find out whether such a restriction applies to the organization. HIPAA organizations can export metadata.